Every morning Keiko, an office administrator at an architecture firm, stars client messages, files newsletters away and fixes wrong labels by hand. A colleague who writes TypeScript offers to script the routine and asks which mailbox actions are available.

The email-agent demo in anthropics/claude-agent-sdk-demos, one of the Claude Agent SDK demos, gives each listener (a TypeScript file that responds to email events) a `ListenerContext` with seven email operations:

```typescript
archiveEmail(emailId: string): Promise<void>
starEmail(emailId: string): Promise<void>
unstarEmail(emailId: string): Promise<void>
markAsRead(emailId: string): Promise<void>
markAsUnread(emailId: string): Promise<void>
addLabel(emailId: string, label: string): Promise<void>
removeLabel(emailId: string, label: string): Promise<void>
```

All arguments are strings, and every method returns `Promise<void>`. Five of them take only the email ID, while `addLabel` and `removeLabel` also take the label. Keiko's colleague could write `await context.addLabel(email.messageId, "Finance")` for an invoice, use `starEmail` for client messages and use `archiveEmail` for newsletters.